**Is there any platform where customer EFS support isn't spelled out model by model?**

One: Claude Platform on AWS. For Enterprise Frontier Safeguards (EFS) on customer traffic, the feature that places eligible customers' safety data in a bucket you or they hold, its model support is stated as "All models". The other four platforms enumerate names: 16 each for the Claude API and Claude Models on Google Cloud (Anthropic managed), and three each for Amazon Bedrock (bedrock-runtime) and Claude Models on Google Cloud (Google managed). The wider wording doesn't change the status, because support on Claude Platform on AWS is still beta and goes through the Messages API.